Hold off on creating even the first user profile if you intend to have a single one stand for an entire application. For companies that offer Enterprise Frontier Safeguards (EFS) to customers through Claude Platform on AWS or Claude Models on Google Cloud (Anthropic managed), the order matters: the question goes to the Anthropic account team first, while no profiles exist yet. This rule covers the option of using one user profile for your whole application.